**How much background should I explain to Claude in a Skill?**

*I write docs for junior developers, so my habit is to define everything. Should an Agent Skill be written the same way?*

Drop that habit here. The default assumption for authoring an Agent Skill is that Claude is already very smart, so include only context Claude doesn't have yet. Put each piece of information in `SKILL.md`, the Skill's instruction file, through three questions:

- "Does Claude really need this explanation?"
- "Can I assume Claude has this information?"
- "Does this paragraph justify its token cost?"

For instance, a Skill for extracting PDF text can skip describing what a PDF is or how libraries work. Naming the library to use and showing a short snippet is enough.